The semester has ended, and a university course's lab-grading agent can leave the department's cluster. It runs on self-hosted Claude Managed Agents on Kubernetes. The teaching assistant has already copied the needed files, since the uninstall deletes both namespaces and every session's `/workspace` volume.

First, stop the dispatcher, which gives sessions their sandboxes, and delete the sandboxes:

```bash
kubectl -n cma scale deployment/cma-dispatcher --replicas=0
kubectl -n cma delete sandboxwarmpools --all
kubectl -n cma delete sandboxclaims --all
```

On GKE, add `kubectl -n cma delete sandboxes --all`. Then repeat the following until the sandboxes, their pods, and their volumes have disappeared. Any `cma-egress` pods are expected to remain until the final step.

```bash
kubectl -n cma get sandboxes,pods,pvc
```

Finally, remove both charts and both namespaces:

```bash
helm uninstall cma --namespace cma
helm uninstall cma-server --namespace cma-server
kubectl delete namespace cma cma-server
```